The `bypassPermissions` mode of the Claude Agent SDK, which auto-approves tool uses without prompting except for the actions no mode auto-approves, has an account requirement on Linux and macOS. On those two operating systems, use the mode as a non-root user. Doing so avoids a failure at startup. Because Claude gets full system access in this mode, it is intended only for controlled environments.